**Q: My Zoom auth looks fine, yet the API call still fails. My hunch is that the kind of app I registered might not suit the grant I'm using. Is that plausible?**

Yes, and it's one of the things to verify. The OAuth runbook in the partner-built Zoom plugin for Claude (in the anthropics/knowledge-work-plugins GitHub repository) has a flow-to-app-type guardrail for this. Using `account_credentials` requires an app that supports the S2S flow. Using `authorization_code` requires an app and a redirect configuration that support user consent.

When auth appears valid but the Zoom API call fails, the runbook says to verify three assumptions: app type, scope level and account ownership. Your hunch covers the first, so check the scope level and account ownership as well.